**400 error after adding a `fallbacks` list to Claude Haiku 5.5**

*Our shared request builder attaches a fallback list to everything. It works for Opus but fails on Haiku 5.5. Wrong model name?*

No name would pass, because Claude Haiku 5.5 has no permitted fallback models at all. It offers neither server-side fallback nor fallback credit, and any `fallbacks` list on it returns a 400 error. Switching to `fallbacks: "default"` won't rescue refusals: a declined request simply stays declined.

Have your builder skip the list for Haiku 5.5. To get an answer after a refusal, send your own retry, which can go to any model since it has no credit token. Budget for it, because that retry pays the full price of writing the fallback model's cache.